After saving a dozen experiences in the bucket list app that Claude built for her, an accountant has run out of ideas. A button that picks a random card wouldn't help, since she wants something that reflects her taste.

Her app is an artifact, an interactive app built in a Claude conversation, and artifacts can call Claude. She can request this: "Add a 'Surprise me with something new' button. When I tap it, have the app send my saved experiences to Claude and ask it to suggest one I haven't considered." She should also ask that the suggestion fit the patterns in her choices and that the app show Claude's reasoning. Claude generates the recommendation on the fly from her saved items. No static logic produces it.